Anthropic's guide "Deploying Claude across your organization: How Anthropic uses Cowork" walks readers through deploying Claude Cowork across a business function. It covers three topics. The first is where to start, the second is how to structure a pilot, and the third is best practices for scaling what works. Finance, legal, sales, and product are the Anthropic teams that supply examples for the walkthrough.